# Runbook: applications that edit conversation history on the newest Claude models

**Scope.** Services that change earlier turns of a conversation containing thinking blocks before sending it back to Claude.

**1. Check the model.** The history-editing enforcement tied to thinking block binding covers every account on Claude Opus 5.6, Claude Sonnet 5.6, Claude Fable 5.2 and Claude Mythos 5.2.

**2. Know the controls.** The thinking block-binding controls are `thinking.block_binding` and `input_transformations`. They are a beta named `thinking-binding-controls-2026-08-01` on the Claude API, Claude Platform on AWS, Amazon Bedrock and Vertex AI.

**3. Put the value in the right place.** The name is identical across those platforms, but its location is not. Vertex AI and Claude in Amazon Bedrock read it from an HTTP header:

```
anthropic-beta: thinking-binding-controls-2026-08-01
```

Bedrock's InvokeModel API reads it from a body field:

```json
{
  "anthropic_beta": ["thinking-binding-controls-2026-08-01"]
}
```

**4. Prepare for rejection.** Support on Microsoft Foundry has not been confirmed either way. On any platform that rejects the header, use strip-and-retry.

**5. Keep the display beta separate.** The binding beta does not unlock `thinking.display: "updates"`. That setting has its own beta, `thinking-display-updates-2026-08-18`, passed in the way each platform expects, and a request lacking it fails because `"updates"` counts as an unknown `display` value. It is in beta on the Claude API, Claude Platform on AWS, Bedrock, Vertex AI and Foundry. All four models from step 1 support it, as do Claude Fable 5.1, Mythos 5.1, Fable 5, Opus 5.5 and Sonnet 5.5 (with adaptive thinking).